Keys carrying `read:org_audit` can read Safety Cases and Safety Notices on Claude Platform, within three limits. The beta Safety Cases API, which serves the Safety Cases that Anthropic sends for review, has to be available. The key's organization must have a parent organization. And the key sees the Safety Cases and Safety Notices of that same organization only. When the organization has no parent, a `read:org_audit` key cannot read them.